**Three possible homes for the key**

A ski-resort chatbot runs on Azure, while most tutorials its developer has seen assume AWS. He wonders whether using his own encryption key with Claude means opening an account at a second cloud provider.

Customer-managed encryption keys (CMEK) let a customer's key protect the data keys that encrypt data stored at Anthropic. That key lives in one of three services:

- AWS KMS
- Google Cloud KMS
- Azure Key Vault

Azure Key Vault is on the list, so it is the natural candidate for a team already on Azure. One cost check belongs in the plan: the cloud provider might charge for the key, so the developer should look at the provider's pricing before creating it.